**We maintain Claude API clients in several languages. Is matching on a specific error code done the same way in each SDK?**

Go was the exception. In the SDK update of November 4, 2026, Anthropic gave each Claude API error code its own exception class, so a handler could target one cause of failure by its class. In Go, each error code was a constant instead, so Go code compares against that constant.

What the errors contained was the same: each API error carried the API's error code, message, and details, with no need to parse the response body. To use error codes, developers had to update to the latest version of the SDK, so check the installed version in each of your clients.